**Plugin folder sources that `disableSideloadFlags` rejects**

`disableSideloadFlags`, the managed Claude Code setting that blocks flags such as `--plugin-dir`, also rejects plugin folders from two other sources. When the `CLAUDE_CODE_PLUGIN_DIRS` environment variable names a plugin folder, Claude Code v2.1.280 or later exits at startup with an error that names the variable and says to unset it. When an Agent SDK application passes plugin folders to `reloadPlugins()` in the `addPlugins` option, that call fails with an error on v2.1.301 or later, and the session continues with the plugins it already had.